**Q: Some of my prospects only have phone numbers. Am I right that outreach-composer won't write emails for them or make up an address?**

Yes. The outreach-composer skill in Anthropic's Small Business plugin gives Claude a firm rule: "Never draft an email for a contact with no email address, and never guess one to make the batch look complete."

Its gotchas file gives two reasons. An email drafted for someone with no address can never be sent. Filling the gap by inventing an address or guessing one from a pattern is how a sending domain gets flagged. The file's example of the mistake is an owner saying "Write all 12." and Claude producing 12 emails, three of them for contacts who have only a phone number.